Published evidence on drug interactions, boxed warnings, package inserts, prescribing information and drug labels can be researched through one free Claude marketplace plugin. Its drug information also extends to DailyMed, the NDC directory with NDC lookup, drug shortages, the Orange Book and Purple Book, patents and exclusivity, biosimilars, generic drugs, product-specific guidance and postmarketing requirements. That plugin is Arca Life Sciences (Arca FDA, Trials & PubMed), and what it returns is for research rather than medical advice.